**I run an authorization server for MCP. Can I just start adding `iss` to successful redirects and leave everything else alone?**

Not quite; there are two more things to cover. The MCP authorization specification (2026-07-28) says authorization servers SHOULD include the `iss` parameter, which identifies the issuer, in authorization responses as defined in RFC 9207 Section 2, and that recommendation covers error responses as well as successful ones. Inclusion is a SHOULD, but once your server does include `iss`, advertising it is mandatory: the server MUST set `authorization_response_iss_parameter_supported` to `true` in its metadata (RFC 9207 Section 2.3). Make sure the parameter is really being sent when you set the flag, because MCP clients reject a response that lacks `iss` when that field is `true`.